Leads and helpers alike were told that speed counts in Anthropic's timing experiments with Claude Opus 5.5 on the Claude API. The first `user` message finished its task description, left a blank line, and added: "Time matters here: do not spend time that can be avoided, and the earlier a correct result is obtained, the better." Every helper agent's brief finished with those words too. That line is the urgency sentence, and it was measured as a pair with a clock of elapsed seconds, so the reported results describe both changes in combination.